Forty plugins into her company's catalog, Lena hears that people see only terse identifiers like `tf-chk` and can't find what they need.

Plugin entries in Claude Code's `marketplace.json`, the file defining a marketplace, have fields for presentation. `description` appears in `/plugin` listings and details. `displayName` is a human-readable name for the UI; if neither the entry nor the plugin's `plugin.json` manifest sets one, users see the plugin's `name`. `category` is free-form and organizes the catalog, while free-form `tags` support search. `relevance` holds signals that tell Claude Code when to suggest the plugin.

```json
"displayName": "Terraform Checker",
"description": "Reviews Terraform changes",
"category": "infrastructure",
"tags": ["terraform", "review"],
"metadata": { "team": "platform" }
```

Lena records the responsible team in `metadata`, a free-form object for a maintainer's own fields. Claude Code doesn't read it.